**Testing it without waiting until Sunday**

Noah, a mobile developer, saves a job meant to run once a week. Nothing starts, and he doesn't want to wait days to learn whether his instructions work.

This is normal for a Claude Code cloud scheduled task, a saved prompt with repositories and connectors that runs automatically in the cloud. After he clicks **Create**, the dialog closes and the new task's detail page opens. The task then runs the next time one of its triggers matches, which for a weekly schedule may be days off.

To start a run immediately, Noah clicks **Run now** on the detail page. The run counts against his claude.ai account's usage and limits like any other. Cloud scheduled tasks in Claude Code are in research preview on Pro, Max, Ultra, Team, and Enterprise plans.